**The cache refresh window after a new signing key**

The cache refresh window is a period of up to 1 minute in which Workload Identity Federation exchanges on Claude Platform might fail with a signature error. It affects issuers in `discovery` or `explicit_url` mode, where Anthropic caches the JWKS (the issuer's public key set) it fetched. If the identity provider rotates its key and begins signing with the new one immediately, tokens carrying that signature can be rejected until the cache refreshes.